**Q: What does "standalone" mean for a Claude Console organization, and why does it change how I troubleshoot the Compliance API?**

A standalone Claude Console organization is one that has no parent organization. It matters because such an organization cannot create a Compliance Access Key (the `sk-ant-api01-...` key type). Many fixes for a 403 `permission_error` consist of creating that key with a certain scope selected, and none of those fixes apply to a standalone organization.

What it can do is query the Activity Feed at `GET /v1/compliance/activities`. For that it uses a Console Admin API key (`sk-ant-admin01-...`), and the key must have been created while the Compliance API was enabled.